**An `errored` scan after marketplace synchronization**

`errored` is how the content scan ends for a plugin that is new to a marketplace and contains files the scan cannot check. This applies in a Claude Enterprise organization with content scanning on. The synchronization stores the plugin, but the `errored` scan withholds it from members. Existing plugins are treated differently: an update with such files is skipped if the synchronization finds the problem, and the served version (the one members receive) stays unchanged. Marketplace validation in the Plugins API reports no error for these files beforehand.